**`managed-settings.json` for Claude Code**

`managed-settings.json` is the file in which administrators deploy an organization's Claude Code settings, called managed settings. The same JSON can also go out through MDM (mobile device management) or through server-managed settings, which are set in the claude.ai console. The file has to be valid JSON with no comments, because Claude Code doesn't accept comments in a settings file. A minimal file looks like this:

```json
{
  "cleanupPeriodDays": 7
}
```